**The high effort notch is no guarantee of quality**

The high effort notch, the upper end of the effort setting for a Claude model, does not reliably score better than the low notch. On single-run screens in one measured model family, high came in below low. The difference fell within the measured noise band of about ±6, making it a tie, and high consumed 1.7× the tokens. The staircase walk over model tier and effort is therefore built so that it never leans on quality improving with effort.